**Signing in to Claude Code, I saw a row saying `Telemetry collector that also gets your token`, followed by a host name. What token is that, and is it only good for Claude?**

It's your access token from in-app Workforce Identity sign-in or in-app Entra ID sign-in, and it isn't limited to Claude. Your administrator set **Collector authentication** in the Enterprise Admin Console to **Reuse the inference credential**, so Claude Code 2.1.345 and later sends that token to the organization's OpenTelemetry collector. The row on the sign-in screen shows that collector's host.

With Workforce Identity, the Google Cloud token gives access to everything you can reach in Google Cloud. With Entra ID, the Microsoft token gives access to the Azure AI services you can reach. Administrators should use this option only for a collector they operate.